**Q: My custom tool call came back as allowed. What is my client supposed to do now?**

Run the tool and send `user.custom_tool_result`. For a custom tool, meaning a `tools.custom` entry of the Anthropic Terraform provider's `anthropic_beta_bedrock_agent` resource (a Managed Agents agent on Amazon Bedrock), the server evaluates the tool's `permission_policy` on each call. It puts the decision in `evaluated_permission` on the call's `agent.custom_tool_use` event.

When that decision is allow, execution falls to the client, which reports back through `user.custom_tool_result`. The extra `user.tool_confirmation` step belongs to the ask decision. A custom tool's policy defaults to `always_allow`.